**Where do I put the secrets file, and who should own it?**

*I wrote `secrets.yaml` for our self-hosted Agent Proxy. Should I make the proxy's account its owner so it has full access?*

No. The secrets file lists where each credential value is and which hosts it may go to, and on a Linux VM the proxy's account should be able to read it but not change it. Install it on the proxy's VM with root as owner, the `agent-proxy` group, and mode 640:

```bash
sudo install -m 640 -o root -g agent-proxy secrets.yaml /etc/agent-proxy/secrets.yaml
```

In Kubernetes, the file goes in a ConfigMap. Run this from the folder that contains it, replacing `<context>` and `<namespace>` with the proxy's cluster context and namespace:

```bash
kubectl --context '<context>' -n '<namespace>' create configmap agent-proxy-secrets-file --from-file=secrets.yaml
```